Expiry and revocation both end the connection between a Claude Enterprise MCP tunnel install and Anthropic. The credential behind both events is the connect token, which the tunnel client in the tunnel stack picks up as it starts. Once that token passes its expiry, the client drops off soon afterward, and if an Owner revokes the token, the install that uses it is disconnected.